`speech_to_text.convert` is the ElevenLabs Python client method that transcribes the user's audio in the Claude Cookbook notebook "Low latency voice assistant with ElevenLabs". It is given the audio as `file` and the model `scribe_v1`, and the recognized words are in the result's `text` attribute. Since `audio_data` is an `io.BytesIO()` buffer that was just written to, the notebook rewinds it with `seek(0)` first.

```python
audio_data.seek(0)
transcription = elevenlabs_client.speech_to_text.convert(file=audio_data, model_id="scribe_v1")
print(f"Transcribed text: {transcription.text}")
```

The sample run transcribed "Hello, Claude." in 0.54 seconds.